**My question for Claude is sitting in a Java `String`. What turns it into a request, and what type comes back?**

Pass it to `.addUserMessage(...)` on `MessageCreateParams.builder()`. That method of the Anthropic Java SDK accepts a plain string and adds it as a user turn. Set the model and the max-tokens value on the same builder, call `.build()`, and send the result:

```java
var client = AnthropicOkHttpClient.fromEnv();
String question = "Why do leaves change color in autumn?";

var params = MessageCreateParams.builder()
    .model(Model.CLAUDE_OPUS_5_6)
    .maxTokens(1000)
    .addUserMessage(question)
    .build();

Message message = client.messages().create(params);
```

`client.messages().create(params)` returns a `Message`, imported from `com.anthropic.models.messages` along with `MessageCreateParams` and `Model`. Claude's text is in the blocks of `message.content()`. `Model.CLAUDE_OPUS_5_6` selects `claude-opus-5-6`.